**Quick one:** Can I just delete the sandbox pods when rolling back self-hosted Claude Managed Agents on Kubernetes?

**Answer:** Deleting them is the last of three commands. First stop the dispatcher, the component that manages sandboxes, and wait for its running pods to go away:

```bash
kubectl -n cma scale deployment cma-dispatcher --replicas=0
kubectl -n cma wait --for=delete pod -l anthropic.com/role=dispatcher \
  --field-selector=status.phase=Running --timeout=2m
kubectl -n cma delete pod -l anthropic.com/role=sandbox
```

Repeat the set for each environment, with that environment's namespace after `-n` in place of `cma`. This is the first step of swapping the releases, and the servers are stopped after it.